When a script that retrieves the zero data retention (ZDR) eligibility list from the Claude API (beta `platform-efs-attestation-2026-11-05`) fails, the remedy depends on the status. Use a credential with the developer role or higher if either request, the version lookup or the file download, returns 403. Simply retry either one after a 503. Look up the newest version and use its ID if the download returns 404. Pause for 60 seconds if your organization has gone beyond five downloads in a minute, which is the case reported as 429.